**Access from India, Pakistan and other South Asian countries**

When a teacher in Nepal or an analyst in India wonders whether Anthropic's assistant is offered in their country, the answer is yes. People in Pakistan, Sri Lanka, Bangladesh, the Maldives and Bhutan are in the same position. "Where can I access Claude?", an article in the Claude Help Center, names these South Asian countries among the locations with access to Claude.